**Claude Instant retirement table**

Claude Instant is a retired family of Claude models, which means its models are unavailable and requests to them fail. The dates below apply to Anthropic-operated platforms, including the Claude API.

| Model ID | Retired | Recommended replacement |
| --- | --- | --- |
| `claude-instant-1.0` | November 6, 2024 | `claude-haiku-4-5-20251001` |
| `claude-instant-1.1` | November 6, 2024 | `claude-haiku-4-5-20251001` |
| `claude-instant-1.2` | November 6, 2024 | `claude-haiku-4-5-20251001` |

All three versions went out of service on one day, and all three map to one replacement.